The Snyk Security plugin for Claude supports five scanning types. They are SAST (Static Application Security Testing), SCA (Software Composition Analysis), IaC (Infrastructure as Code), Container Security, and SBOM/AIBOM, which stands for Software and AI Bills of Materials. The plugin's listing in the Claude marketplace presents these five, in that order, under the heading "Supported scanning types".